**Steps for sharing a Claude project with a group**

*Enterprise plan. Typed our group's name into the project's share window, nothing came up. What am I missing?*

Check the admin setting first. Sharing a Claude project with a group is in beta for Enterprise plans, and an admin has to turn on "Share projects with this group" in that group's visibility settings. A newly visible group can take a few minutes to show up in the picker. Then:

1. Click "Share" to the right of the project name.
2. Type the group name in "Add people or groups."
3. Select the group, which appears with a group icon and the label Group.
4. Pick "Can view" or "Can edit."
5. Click "Share."

Allow up to five minutes for access changes to apply.